Nine times out of ten, a ski-resort concierge bot built on the Claude API answers guests promptly. The rest of the time a guest waits long enough to close the window, and the developer is about to trim the prompt and hope.

That change may do nothing for those guests. In a Claude API application the typical wait and the slow tail (the small share of tasks that take far longer than the others) respond to different latency levers. So the first job is diagnosis: pull out the slow conversations and learn what they have in common. If they are the first request after a quiet spell, the candidates are pre-warming, a longer cache duration or keep-alives, all three billed. If they wait on a slow tool between model calls, timeouts or caching repeated tool calls fit. The change is chosen only once the cause is known.